A plumber wants a casual selfie-style video explaining his drain service. He has one good photo and wonders whether three segments require three different pictures.

One is enough under the default transition style of the QuickDesign skill's UGC video pipeline, called plain talking-head UGC. It is meant for service explainers, creator selfie content and casual reviews. Every segment uses the same single reference image, with no image edits and no angle changes. The voice stays consistent because segment 1's audio is passed through `--reference-audio` to segments 2..N.

Each segment's prompt describes its own action beat. According to the skill, Seedance 2.0 produces natural variation in gesture, gaze drift and micro-pose from the same anchor, which is enough variety for cuts to feel intentional in casual UGC. The cost is zero image edits, just one R2V (reference-to-video) call per segment.